**Where a mod command's help text shows up in Claude Code**

Typing `/` in a Claude Code session brings up the command list, and after the session starts a command added by a mod is there with a line explaining it, such as "Summarize what changed today". Typing the command plus a space displays a cue about its argument, as in `/standup [days]`. The mod supplies both strings when it registers the command in its `session.start` hook: the list text comes from `description`, and the cue comes from `argumentHint`. In JavaScript:

```javascript
on('session.start', async ($, e, next) => {
  await $.command.register({ name: 'standup', description: 'Summarize what changed today', argumentHint: '[days]' })
  return next(e)
})
```